**How the Plugins API classifies a Plugin's reach**

The Plugins API, available to Claude Enterprise organizations only (not to Claude Platform (Claude Console) organizations or those with HIPAA readiness enabled), describes each Plugin with a Plugin object, such as the one that `POST /v1/organizations/plugins` returns. Its `reach` field says how far the served version, meaning the version claude.ai gives to members, reaches. The value is `remote`, `privileged` or `contained`, and it is `null` for a version that is not classified.

The classes are defined in order. A version is `remote` when it declares an MCP server, a CLI, or something that counts as one of them.

A version that is not `remote` is `privileged` on any of three grounds.

1. **What it declares.** A hook of any type qualifies, even a hook that posts to a URL. So do a monitor, a language server, settings, and a Claude Code workflow. Any file in a `workflows/` folder at the Plugin's root counts as a workflow.
2. **Pre-approved tools.** A skill, command or other Markdown file qualifies when its frontmatter sets `allowed-tools`. Two kinds of value are exempt: an empty one, and one that names only `AskUserQuestion`, `TodoWrite` and `ToolSearch`.
3. **Shell commands in text.** A skill or command qualifies when its text holds a shell command marked with `!`, since Claude Code can run such a command when it loads that text. Text that could turn into such a command once an argument or plugin option is filled in is treated the same way. Other Markdown files can count too, for example any file named `SKILL.md`, or every Markdown file when the server cannot tell which ones Claude Code would load.

A version that meets none of these conditions is `contained`.